On a Sunday walk, the founder of a recipe-costing tool for bakeries thinks of adding supplier chat. He loves the idea and could probably build it in an afternoon. He isn't sure whether any baker has asked for it.

Anthropic's Founder's Playbook expects new feature ideas to surface during the MVP stage, when a startup is building its minimum viable product. It advises founders to bring each idea to Claude and pressure-test it. The question is whether the idea is genuine signal from users or "founder enthusiasm dressed up as product thinking." The check matters because, as the guide explains, each addition seems defensible and takes little effort with agentic coding, yet a sprawling product risks losing direction and momentum. He should put supplier chat through that test with Claude before building anything.